**`seq`, `worker` and `startMs` in MCP Inspector load-test output**

These fields appear in each NDJSON line that the MCP Inspector CLI writes when `--load` is combined with `--output <path>`:

```json
{"seq":18,"worker":0,"startMs":415.02,"latencyMs":30001.4,"outcome":"error","message":"Request timed out"}
```

`seq` holds the run-wide call number, and `worker` identifies the worker that made the call. `startMs` is measured from the start of the run, except in a stepped run (consecutive stages at rising load levels), where it is measured from the start of the stage. Two more fields depend on the mode: a scenario run, which mixes several weighted steps, adds `step`, and a stepped run adds `stage`.